Superpass is a plugin listed in the Claude marketplace on claude.com. It deals with the chip inside a passport or ID card: it tells a person where that chip is and how to read it with an iPhone. The listing sums up the plugin in one line: "Where the chip is in your passport or ID card, and how to read it with your iPhone."